After an update, writers on a company's Linux workstations report that Claude Desktop no longer flags their typos. The administrator hasn't touched any language settings, though her third-party (3P) configuration has long turned off nonessential services.

That setting explains it. In Claude Desktop v2.19675.0 (2026-10-01), `disableNonessentialServices` was extended so that on Linux it also skips the spellcheck dictionary download and turns spellcheck off. The same release added that Linux dictionary download to the Egress Requirements list, which names the outbound traffic the app needs. She has a choice to make. With `disableNonessentialServices` on, the Linux machines skip the download and have no spellcheck. To have spellcheck, she leaves the setting off and uses the Egress Requirements list to let the dictionary download through the firewall.